A shell command that touches only paths within your working directories can still raise a permission prompt in Claude Code if it runs a subshell or changes directory several times. The shell parser can't trace commands like that, and untraceable commands prompt whenever `permissions.blockReadsOutsideWorkingDirectories` is on, a setting that needs v2.1.257 or later. Running the command in the sandbox avoids this prompt, as long as the sandbox enforces the read block.